**Q: I'm writing a small client for Zoom Phone faxing and planned to hardcode `/phone` at the start of every path. Every fax endpoint starts that way, doesn't it?**

One does not. In the Fax tag of the Zoom Phone API, the upload operation has no `/phone` prefix, while the send operation does:

```
POST /fax/files             UploadFaxFiles
POST /phone/fax/documents   SendEFax
```

POST `/fax/files` uploads a fax file, and POST `/phone/fax/documents` sends a fax. A client that adds `/phone` to everything would build the wrong path for the upload. These paths come from the Phone endpoint inventory in the partner-built Zoom plugin for Claude (anthropics/knowledge-work-plugins), which gives the base URL as `https://api.zoom.us/v2`.